Two engineers at a logistics firm are planning an agent that reschedules missed parcel deliveries by clicking through couriers' websites. One proposes running it on Claude Managed Agents and simply adding the web-clicking toolset to it.

That plan hits a limit: the browser use tool, which lets Claude navigate, read, and interact with webpages, isn't currently available in Claude Managed Agents.

The supported route is the Messages API. The application adds one `{"type": "browser_toolset_20260801"}` entry to the `tools` array of its request, runs its own browser, executes each call that Claude returns, and sends back the results. Nothing about the browser runs on Anthropic's side. For a head start, the Python and TypeScript SDKs include a browser toolset class, in beta, and partner integrations exist as well. The engineers should plan the rescheduling agent around a browser that their own application operates.